`ScreenShareManager` is a C++ example class in the screen share subscription guide for the Zoom Video SDK on Windows. The guide belongs to the partner-built Zoom plugin in Anthropic's knowledge-work-plugins repository. The class derives from `IZoomVideoSDKDelegate`, the SDK's callback interface, and manages Canvas API screen share subscriptions across their whole lifecycle. Its constructor receives an `IZoomVideoSDK*` and the `HWND` of the window that displays shares:

```cpp
class ScreenShareManager : public IZoomVideoSDKDelegate {
private:
    IZoomVideoSDK* sdk_;
    HWND mainShareWindow_;
public:
    ScreenShareManager(IZoomVideoSDK* sdk, HWND shareWindow)
        : sdk_(sdk), mainShareWindow_(shareWindow) {}
```